Nurse Hollis used Claude Pro on her iPhone to study for a certification exam. She passed, and on her break she pokes around the app looking for the way to stop paying.

Because she subscribed via Claude for iOS, the subscription and payment are handled on her iOS device, and the app leads her to the right place. To cancel a Pro, Max, or Ultra plan on Claude for iOS:

1. Open the side menu.
2. Tap the gear or your initials at the bottom.
3. Tap "Billing."
4. Select "Manage subscription."
5. Follow the prompts for cancellation.

Hollis can do this at any time, though she needs to act at least 24 hours before her next billing date to avoid paying for another period. Her Pro plan continues until the current billing period is over.